**Leaving space for thinking and the reply together**

Sizing the output limit only for the visible reply is a mistake once a Claude API request uses adaptive thinking, since thinking has to fit as well. This Python call to Claude Sonnet 4.6 allows 16,000 tokens at high effort:

```python
response = client.messages.create(
    model="claude-sonnet-4-6",
    max_tokens=16000,
    thinking={"type": "adaptive"},
    output_config={"effort": "high"},
    messages=[{"role": "user", "content": prompt}],
)
```

Should responses run out of room, they report `max_tokens` as their `stop_reason`. The developer then either picks a lower effort level or increases the limit itself, which is the `max_tokens` parameter.